Three to five single-line findings, left-aligned, sit in the middle of the deal flow digest slide. They mention valuation wherever that information is available. A company logo roughly 0.35" tall precedes every line, and a company without a logo gets a gray circle showing its initial in white. The lines carry no color, except that a small red dot may prefix one about a down round or other negative news. S&P Global's funding-digest skill labels this part of its PowerPoint slide Key Takeaways.